Developers who already filter domains in Claude's Messages API can reuse the field names they know when they move to Managed Agents, where the feature is in beta. A list of permitted hosts is still `allowed_domains`, and a list of forbidden hosts is still `blocked_domains`. Instead of appearing on a tool in a Messages request, the lists belong on the `web_search` and `web_fetch` entries of the agent toolset.